**I'm not an admin. Can I still get OpenTelemetry traces of my Claude calls?**

*I'm a regular developer on our team, and I figured tracing would mean filing a ticket with whoever has admin rights.*

For SDK tracing, there is no ticket to file. OpenTelemetry SDK tracing, where the spans come from the Anthropic SDK, requires no special permission. The setup happens in your code and has two parts: install the SDK, then register a tracer provider. Once that is done, SDK tracing covers the clients that use the Anthropic SDK. Admin permission comes into play for the other option, API tracing, which is configured in the Claude Console or with the Admin API.